**Can I just create profiles for all my customers and let Anthropic filter out whoever doesn't qualify for EFS?**

No, the eligibility check is your job and it comes first. As a platform offering Enterprise Frontier Safeguards (EFS, in beta) on Claude Models on Google Cloud (Google managed), you download Anthropic's eligibility list and look for the end customer on it before you create their user profile. Hang on to the list's ID, which begins with `elst_`, since the creation call needs it to mark the profile as eligible.

When a customer doesn't match anything on the list, take the case to your Anthropic account team.